Capability-first, the approach that puts Claude Opus 5.6 into the first implementation, is meant for complex tasks where intelligence matters most. It is best for:

* Applications where accuracy outweighs cost considerations
* Complex reasoning tasks
* Scientific or mathematical applications
* Tasks requiring nuanced understanding
* Advanced coding and high-autonomy agentic work